`devexpress-office-file-api-excel-export`, a skill in the DevExpress Office & PDF File API plugin from the Claude marketplace, is for building .NET applications with the DevExpress Excel Export Library. The plugin's listing describes that library as doing streaming generation of Excel files with a low memory footprint. The skill is meant for tasks such as generating large Excel reports and writing rows sequentially.